**Sentry × Claude Managed Agents: what the move changed**

Sentry × Claude Managed Agents, after its move from anthropics/claude-cookbooks to anthropics/claude-quickstarts, runs its scheduled triage the same way it did in the old version. Two things are different. The first is how the vault, environment and agent are defined and created: they now come from YAML files and a setup script instead of Python scripts. The second is how the model is set, which is now a field in the agent's YAML file rather than an override.